**I was about to build `read_file` and `write_file` tools so Claude can fix a script inside its code execution container. Is that necessary?**

You can skip them. The Claude API's code execution tool already comes with `text_editor_code_execution`, which creates, views and edits files in the container. Claude gets it automatically once you declare the tool:

```json
{
  "type": "code_execution_20260120",
  "name": "code_execution"
}
```

You don't list `text_editor_code_execution` in `tools` yourself. Because code execution is a server-side tool, these file operations happen on Anthropic's infrastructure and your application executes nothing. Their results appear in the response as `text_editor_code_execution_tool_result` blocks. The same declaration also gives Claude `bash_code_execution` for shell commands, so it can run the script after editing it.